Monday at nine, an email-marketing platform plans to flip a single flag and send all of its subject-line traffic to Claude Sonnet 5.6. The volume is heavy, and it currently runs on Claude Sonnet 5.5 through the Claude API with custom limits. The engineer reasons that an instant cutover is safe since the limits carry across.

They do carry across: on the Claude API, Claude Sonnet 5.6 shares its rate limits with Claude Sonnet 5.5, including any custom limits. One limit is separate, though. Claude Sonnet 5.6 has its own ramp limit, and for that reason heavy traffic should move gradually.

A staged plan fits better than the single flag. The platform's routing code sends a small share of requests to `claude-sonnet-5-6` first and raises the share in steps. During the transition, traffic on both models falls under the same shared rate limits.